**A pairing session on a Python browser agent**

Two developers were finishing a script that lets `claude-opus-5-6` read a web page through the Python SDK's browser toolset, which is in beta. Their driver, `MyBrowser`, subclasses `BetaAbstractBrowserToolset20260801` and wraps `backend`, their own browser automation layer.

```python
client = Anthropic()
with MyBrowser(backend, url_policy=url_policy) as browser:
    runner = client.beta.messages.tool_runner(
        model="claude-opus-5-6",
        max_tokens=1024,
        tools=[browser],
        messages=[{"role": "user", "content": "Open example.com and tell me the page heading."}],
        stream=True,
        run_tools_eagerly=True,
    )
    for stream in runner:
        print(stream.get_final_message())
```

"What goes in `tools`?" Priya asked. "The driver object itself," Tomás said. "The tool runner takes the instance and runs the loop."

She pointed at the last two arguments. He explained that together they enable early start, so a browser call can begin while the response is still arriving.

"Then why doesn't the loop variable hold a message?" Because the runner is streaming, he said, each iteration gives back a stream, and `get_final_message()` returns the completed message from it. A TypeScript port would write `for await (const stream of runner)` and `await stream.finalMessage()`.

Priya's last question concerned cleanup. The `with` block uses the driver as a context manager, which covers it in Python. In TypeScript, the run goes inside `try`, with `finally { await browser.close(); }` after it.

Reading their `close` override, Tomás noticed that it shut down the backend before calling the parent. They swapped the order, because the base class must close first so that no call is using the browser when it goes away:

```python
def close(self) -> None:
    super().close()
    if not self.backend.closed:
        self.backend.close()
```